At a telehealth company, the compliance team has reviewed the code host for two developer channels and nothing else. The workspace administrator is tempted to attach it once at the top level to avoid repeating the setup.

That shortcut spreads the tool too far. In Claude Tag, the Claude app that works in Slack channels, settings on the **Slack** page apply to every channel in every connected workspace, so anything added there reaches channels nobody reviewed. Claude Tag is also not covered by Anthropic's Business Associate Agreement, which makes that reach a problem for a healthcare organization.

The administrator should add the Claude Tag connector, which is how Claude signs in to a tool outside Slack, inside a bundle. The bundle then goes on the two approved channels that need it and stays off the **Slack** page, so the connector never reaches a channel it wasn't reviewed for.